**Q: I'm trying to hook Slack's MCP server up to Claude Code, but it won't register an OAuth client dynamically. Is there a way to hand over credentials I already have?**

There is. Claude Code 2.1.30 added pre-configured OAuth client credentials for MCP servers that don't support Dynamic Client Registration, and the changelog names Slack as an example of such a server. You supply the credentials through two flags used with the `claude mcp add` command: `--client-id` and `--client-secret`. The first carries the OAuth client's ID and the second carries its secret, which lets the server be added with credentials configured in advance.